A museum's web editor, Lucía, has a navigation bar whose submenus open only while the mouse rests on a heading. Clicking the heading loads a different page, so her automated check needs to point at it without pressing anything.

The Claude Messages API browser toolset covers this with `hover`, whose input type is `BrowserHoverInput`. It brings the cursor to a coordinate or an element and does not click. Its `target` field is a `BrowserClickTarget`, which takes one of two forms: a point in the viewport, measured in viewport pixels, or an element reference returned by an earlier `read_page` or `find` result. An optional `tab_id` picks the tab. Pointing at an element by reference:

```json
{
  "target": { "type": "ref", "ref": "ref_7" }
}
```

References belong to the tab that produced them and go stale after navigation or a major re-render.